**Four tools for form responses**

Working with the responses to a form, known as submissions, has its own set of four tool names in Claude: `analyze_submissions`, `export_submissions`, `list_submissions` and `create_submission`. The last is singular, while the other three end in the plural. They come with the Jotform connector for Claude and appear in its marketplace listing next to form tools such as `create_form` and `edit_form`.